Run 3 of Anthropic's Claude Code Migration Kit (C → Rust, 2026-06-11) has cost figures taken from session receipts. Step 3 used about 2.04M subagent tokens across 35 agents and took about 21 minutes. The Step 4 fixers used about 0.51M tokens across 12 agents and took about 3.5 minutes. RUN-NOTES.md introduces the numbers as "Cost, finally on receipts" and notes that target-repo artifacts such as cost logs live in the run repository, not in the kit's.